Anthropic's 2026 Agentic Coding Trends Report relays how engineers say they divide work between themselves and AI. Engineers describe handing AI the tasks that are easily verifiable, well-defined or repetitive. They keep two kinds of work for themselves: high-level design decisions, and anything that requires organizational context or "taste." The report presents this split as the engineers' own description of their practice.